# Case study: the upload succeeded, but sales reps still had the old plugin

A developer at a Claude Enterprise organization shipped a build of `sales-toolkit` through the Plugins API, using the Python SDK and an Enterprise Admin API key with `write:plugins`:

```python
import anthropic

client = anthropic.Anthropic()

with open("dist/sales-toolkit.zip", "rb") as archive:
    version = client.organization.plugins.versions.create(
        "plugin_01Hq3vX8kZcN2mB7pR4tY9wL",
        files=[archive],
        release_notes="Adds the call-prep command.",
    )
```

The call returned a `plugin_version` object with a new `pluginver_` ID and a `content_scan` of `{"status": "processing", "assessment": null, "reason": null}`. She treated that as a release, yet members did not get the new command.

**Diagnosis.** Storing a version and serving it are separate outcomes. The test is to fetch the plugin, which needs `read:plugins`, and compare IDs:

```python
plugin = client.organization.plugins.retrieve("plugin_01Hq3vX8kZcN2mB7pR4tY9wL")
print(plugin.served_version_id == version.id)
```

It printed `False`.

**Cause.** The plugin was pinned, meaning that it was fixed to a chosen version. Uploads to a pinned plugin are kept but go unserved until someone selects them. An unpinned plugin behaves differently: it normally serves a new version once that version is stored, and with content scanning on, members can lose the plugin.

**A less likely cause she ruled out.** On rare occasions even an unpinned plugin stores an upload without serving it, which can occur while a version saved in claude.ai is awaiting its scan. Setting `served_version_id` to the new version is the remedy there, at a cost: the request pins the plugin, and a pin cannot be removed through the API or in claude.ai.